# Post-incident review: a C# job that installed cleanly and failed at run time

*This is an illustrative scenario for teams adopting Claude API version `2026-10-21`.*

**What happened.** A reporting job written in C# reached Claude through Vertex, using the core `Anthropic` package and the companion package `Anthropic.Vertex`. An engineer raised `Anthropic` to 13.0.0, the first C# release that uses API version `2026-10-21`, and left `Anthropic.Vertex` on a release earlier than 1.0.0. Both packages installed side by side, the change was merged, and the job failed on its next run.

**Cause.** Installation was treated as proof that the upgrade was finished. For six C# packages it proves nothing: releases of `Anthropic.Bedrock`, `Anthropic.Vertex`, `Anthropic.Foundry`, `Anthropic.Aws`, `Anthropic.GoogleCloud` and `Anthropic.Mcp` below 1.0.0 still install next to `Anthropic` 13.0.0, yet they can fail when they run. Their 1.0.0 releases need `Anthropic` 13.0.0, so the two upgrades belong together.

**Contributing factor.** Nobody had tested the job against `2026-10-21` before the release.

**Actions.**

1. Move `Anthropic.Vertex` to 1.0.0 in the same change as `Anthropic` 13.0.0.
2. Apply the same pairing in our other languages. TypeScript platform packages go to v1 with the core SDK, and Java platform artifacts go to 3.0.0 with theirs.
3. Complete both kinds of migration work for leaving `2023-06-01`: fix every API breaking change that touches the job, and make the code edits that the new SDK version requires.
4. Test against `2026-10-21`, then release the version bump and the fixes as one unit.

**Out of scope.** A second service calls a model numbered 4.6 or lower on Amazon Bedrock. It stays on its present SDK version, because Bedrock offers `2026-10-21` only for Claude 4.7 and later models.